**Annotated timeline: ten minutes at the keyboard of a Managed Agents session**

Marco is supervising a Claude Managed Agents session through the terminal view of the `ant` CLI. The agent's tools use the `always_ask` permission policy, so calls wait for approval.

**14:00.** He runs the beta command `ant beta:sessions connect sesn_011CZkZAtmR3yMPDzynEDxu7`. He did not pass `--verbose` (`-v`), so detail starts collapsed.

**14:01.** Wanting to know what the earlier tool calls did, he presses Ctrl+O. Tool inputs and results, token usage and status events appear. Pressing it again would hide them.

**14:02.** PgUp takes him back through the transcript, and PgDn moves him forward again. Because he scrolled up, the view has stopped following live activity.

**14:04.** Nothing new has scrolled in, and he remembers why. End resumes following.

**14:05.** A tool call pauses. The input line now reads "Allow tool call?" and offers "Yes", "No", and "No, and tell the agent why". The same prompt would appear under the `auto` policy for a call on which no determination was made.

**14:06.** He picks the third option and types "Leave the changelog alone." The CLI sends a `user.tool_confirmation` event that carries his sentence as `deny_message`.

**14:08.** He composes a three-line list of follow-up instructions, pressing Ctrl+J between lines. Alt+Enter would do the same. A bare Enter at that point would have sent the unfinished text.

**14:09.** Enter submits the finished list as one `user.message` event.

**14:10.** The next paused call looks right, so he chooses "Yes". That answer also goes out as `user.tool_confirmation`.